`ComputerDoubleClickInput` is the input type for the `double_click` action of the computer toolset in the Claude Messages API. It double-clicks the left mouse button at the specified (x, y) pixel coordinate, or at the current cursor position if `coordinate` is omitted. The `coordinate` field is optional, may be null, and as an array holds exactly two numbers: x pixels from the left edge, then y pixels from the top edge.

```json
{ "coordinate": [640, 360] }
```